Naming browser tabs is your application's job when Claude works through the Claude API's browser use tool. You can pass along the page identifiers your automation library already provides, or generate strings such as `tab-1` and `tab-2` from a counter, provided each stays stable. Avoid recycling an identifier while an earlier result still shows a tab under it as open. The string you choose is the tab's `tab_id`, reported in the `tabs` list of the `browser_state` content block and used by Claude to refer to that tab.